Set `inference.model_fallback` to `false` on a self-hosted Claude Managed Agents server when its gateway rejects server-side fallback and every turn fails as a result. The case concerns a model gateway whose address is given in `ANTHROPIC_BASE_URL`, which might refuse the server-side fallback field or header in a request. The value belongs in the server's settings file:

```yaml
inference:
  model_fallback: false
```